A developer who maintains a log-fetching function is asked whether it could return only the important lines. She wonders why an agent redesign would depend on that.

The support-desk as-tool plan in Anthropic's anthropics/single-agent-loop-kit repository (2026-10-09) puts this question to the example's diagnostics team: can `fetch_device_logs` filter by level, or return only ERR and WARN lines?

The `diagnostics` subagent was given the verdict `as-tool`, at medium confidence, because it reads a 900-line log at a median of about 31,200 input tokens per call and returns five sentences. Only 7 of those lines matter, 5 ERR and 2 WARN. With filtering, the plan says, the read drops to a few hundred tokens. In that case `diagnostics` becomes a `fold` with a better tool, meaning its job moves into the main agent, and the as-tool change is only a stopgap.